A systems administrator at a hotel group is building an iOS/iPadOS app-protection policy in Microsoft Intune and keeps typing "Claude" into the app search with no result. His company has Claude's Enterprise plan and wants to roll out Claude for Intune, the managed version of Claude for iOS.

The search fails because Microsoft's list of protected apps doesn't include Claude for Intune yet. Until it does, the app is added by hand with its bundle ID, the identifier that names the app. In the policy's Apps tab, with "Target policy to" set to "Selected apps," he clicks "+ Select custom apps" and types:

```
com.anthropic.claudeforintune
```

He selects that entry so that it appears under Selected Apps, and only then clicks "Select." Back in the Apps tab, he confirms that the bundle ID is shown under Custom apps before clicking "Next."